On-call staff at a warehouse-robotics software firm keep escalating the same ticket: a customer who should have a standing in Anthropic's safeguards program shows none. The lead engineer wants a runbook.

On Claude Platform, that standing is the Enterprise Frontier Safeguards (EFS) status, `programs.efs`, on the customer's user profile. When the firm marks its own customers as eligible, an unexpected `null` is diagnosed in order:

1. Retrieve the individual profile without any beta whose name starts with `user-profiles-`, since some of them omit `programs`.
2. Retrieve it with the `platform-efs-attestation-2026-11-05` beta and look for the mark in `policy_attestations`.
3. If no mark exists and the firm found the customer eligible, mark them. Never mark a user profile for the whole application.
4. If a marked customer's status remains `null`, ask the Anthropic account team.

Only step 1 applies to customers who apply to Anthropic directly.